A platform engineer at a game studio has just been handed a new key and wants a quick check that it can read the studio's Claude event history before he wires it into a nightly sync job. One small response is all he needs.

The Activity Feed of the Compliance API suits this test. It is the organization's list of activity events, served at `GET /v1/compliance/activities`, and it is available to any key that carries the `read:compliance_activities` scope. A scope is a permission granted to a key. With `limit=1`, the call returns the organization's most recent activity event:

```bash
curl --fail-with-body -sS \
  "https://api.anthropic.com/v1/compliance/activities?limit=1" \
  -H "x-api-key: $ANTHROPIC_COMPLIANCE_ACCESS_KEY" \
  -H "anthropic-version: 2026-10-21"
```

A successful reply is a JSON object whose `data` array holds that event.